A product manager, back from leave, asks what the team decided about the API redesign. The search finds four fragments: a chat message, an email, a design document and a completed task. He wants one answer he can trust.

In Anthropic's enterprise-search plugin, this job belongs to the knowledge-synthesis skill, which calls itself "the last mile of enterprise search." It takes raw results from ~~chat, ~~email, ~~cloud storage and ~~project tracker, which are placeholders for connected tools, and produces a single narrative. In the skill's own example, the narrative says the team chose REST over GraphQL and that Sarah made the call. A dated list follows:

```
Sources:
- ~~chat: #engineering thread (Jan 14)
- ~~email: "API Decision" from Sarah (Jan 15)
- ~~cloud storage: "API Design Doc v3" (updated Jan 15)
- ~~project tracker: "Finalize API approach" (completed Jan 15)
```